**`anthropic_beta_bedrock_memory_store` data source**

`anthropic_beta_bedrock_memory_store` is a data source in the Anthropic Terraform provider, whose code lives in the GitHub repository anthropics/terraform-provider-anthropic. It retrieves a `memory_store` on Amazon Bedrock, which is a named container for agent memories. Such a store is attached to a session via `resources[]`. The provider is in public beta, and Anthropic warns that breaking changes requiring updates to a configuration may come as development continues.